# Decision guide: which cloud and which credential for Claude

Two early choices face a team adopting Claude: whether to use it through a cloud provider, and how code authenticates to the Claude API.

## Using Claude on your cloud

These options let you keep the account and billing you already have.

**Are you on AWS?** There are two routes, and they differ in who operates the service. Choose Amazon Bedrock for a service that AWS operates inside the AWS security boundary. Choose Claude Platform on AWS for a service that Anthropic operates and bills through AWS Marketplace.

**Are you on Google Cloud?** Look at Claude Models on Google Cloud. Its operator is Anthropic or Google, and the bill arrives through Google Cloud.

**Are you on Azure?** Microsoft Foundry offers Claude on Azure-native endpoints, and you pay through the Azure Marketplace.

## Picking a Claude API credential

The location of the running code decides this one.

| Where the code runs | Credential |
| --- | --- |
| Your own machine | Sign in with the CLI, Anthropic's `ant` tool |
| CI | Workload Identity Federation |
| A server with an identity provider | Workload Identity Federation |
| A case where neither method works | Developer API key |

A tool that needs a key is a typical example of the last row. One project can land in several rows: a developer signs in with the CLI while experimenting on a laptop, and the same project's CI pipeline uses Workload Identity Federation.